**Q: I expected the organization banner change to come through as plain text, and the Slack one as on/off. Why doesn't either match?**

Both are maps. The Compliance API's `GET /v1/compliance/activities` records these changes inside a `ClaudeOrganizationSettingsUpdated` activity, in its `updates` array. The organization banner setting uses `type` `"organization_banner_settings"`, and the Claude in Slack setting uses `type` `"claude_in_slack_settings"`.

For these two updates, `current_value` and `previous_value` are optional and typed `map[unknown]` or null. That means a collection of keys whose values have no declared type, rather than a string or a boolean. Deserialize them into a generic dictionary, allow for null or a missing field, and compare the two maps to see what differs between the earlier and later setting.